A founder building software for finance teams wants to hear from other builders before changing the model under her product. Anthropic's February 5, 2026 finance article quoted two. Aabhas Sharma, CTO of Hebbia, said: "With Claude Opus 4.6, creating financial PowerPoints that used to take hours now takes minutes." He also reported tangible improvements in attention to detail, spatial layout, and content structuring. Nico Christie, Co-Founder and CTO of Shortcut AI, said real-world tasks that were challenging for Opus 4.5 suddenly became easy with Claude Opus 4.6, and added: "This feels like a watershed moment for spreadsheet agents on Shortcut." One quote concerns slide decks and the other spreadsheets, and each reflects that executive's own experience.